Three weeks into a new job at a logistics company, Idris has inherited a LinkedIn ad account that a predecessor set up. He does not know which settings are sound, and he wants a full review before touching anything.

The skill meant for this is `linkedin-account-audit`, part of the LinkedIn Ads Skills by PaidSync.ai plugin in the Claude marketplace. Its description says that it audits a LinkedIn Campaign Manager account end to end, and conversion tracking comes first in the order. The audit also covers campaign groups and objectives, targeting and audience size, the Audience Network and Audience Expansion, and bid strategy.

Idris can have the audit work from his Campaign Manager exports or live through the bundled PaidSync connector. According to the listing, the plugin's skills ask for his approval before any change.